Bidding at a regional auction house peaks on Saturday evenings, and the developer of its lot-lookup assistant dislikes depending on one machine. He has a single VM today and wonders whether adding a second one later means redesigning everything.

MCP tunnels on Claude Platform (in research preview, with access by request) have a Docker Compose deployment that suits this path. It runs the tunnel stack, made up of the `cloudflared` and `mcp-proxy` containers plus a `setup` service when programmatic access is used, as hardened containers on a single host. The same configuration can be replicated across multiple hosts for availability, so he can start with one VM and repeat the configuration on another.

The Compose setup is one reference approach. As the operator, he is responsible for adapting it to meet his organization's security requirements.